**Giving a team conversations and nothing more**

Luis manages software for a parks department's visitor-services staff. They draft replies to the public and need a plain conversation with Claude on their desktops. He would like to keep the file analysis and Cowork features out of their app so that training stays short.

The fit is the **Chat only** choice in Claude for Government. Release 2026.10.21.1 added it to the **Claude Desktop home** setting on the Config pages. It gave members Chat without Advanced file analysis or Cowork.

Luis opens the Config page, finds **Claude Desktop home** and selects **Chat only**. With this choice, the new home screen shows on Claude Desktop 2.2553.0 or later. Release 2026.11.03.1 added a confirmation before a Config save turns off Chat, Advanced file analysis or Cowork for members who have them, so he may be asked to confirm.